**Q: With the Zoom plugin's webhook example, every `meeting.ended` event triggers post-meeting processing, correct?**

Not every one. In the Zoom plugin's meeting-events example (anthropics/knowledge-work-plugins), the ended handler acts only when state for that meeting already exists in the in-memory `meetingState` map, which the `meeting.started` handler creates. The participant joined and left handlers have the same condition. When state is present, the ended handler marks the meeting `ended`, copies `end_time` and `duration` (in minutes) from `payload.object`, and starts post-meeting processing with `processMeetingRecords`.

```javascript
const { object } = payload;
const state = meetingState.get(meetingId);

if (state) {
  state.status = 'ended';
  state.end_time = object.end_time;
  state.duration = object.duration;

  await processMeetingRecords(meetingId, state);
}
```